**Adding an eval keyword to `script-src`**

Putting `'unsafe-eval'` into the `script-src` directive of a Content Security Policy, or `'wasm-unsafe-eval'` on browsers that support that keyword, resolves a refusal to compile WebAssembly. The refusal appears as this message:

```
CompileError: WebAssembly.instantiate(): Refused to compile...
```

The Zoom plugin for Claude, a partner-built plugin in anthropics/knowledge-work-plugins, documents this error and its fix in its browser support reference for the Zoom Meeting SDK for Web.